**If iOS strips the `Referer` header, are my MCP tool calls from the Claude iPhone app going to hit the same problem as my app's images?**

They aren't affected by it, because they take a different route. The missing `Referer` matters for requests your MCP App sends straight from the user's device, such as loading JavaScript bundles and images or calling your own API from client-side code. MCP tool calls are proxied through Claude's backend, so they leave from Anthropic's published IP ranges and not from the user's phone. When you hunt for a `Referer` rule to change, focus on the hosts that your app's client-side code contacts directly.